**Comparison: How the privilege-log-review Skill Treats Different Jurisdictions**

The privilege-log-review skill, part of the litigation-legal plugin in Anthropic's claude-for-legal repository, treats jurisdiction as relevant in two ways: it affects whether disclosed documents may be used at all, and it affects which privilege rules apply. The descriptions of use restrictions below are the skill's own.

| Jurisdiction | Restriction, as the skill describes it | Practical point |
|---|---|---|
| England & Wales | Under CPR 31.22, documents obtained through disclosure are subject to the implied undertaking and may be used only for the purpose of the proceedings in which they were disclosed. | Exceptions are court permission, consent of the disclosing party, or the document having been read in open court. Use without permission for a different matter, a different claim or a commercial purpose is a contempt. |
| US | Protective orders and Rule 26(c) may impose similar restrictions. | Check the order. |
| Other jurisdictions | Similar restrictions commonly apply. | Check the local rule. |

Whatever the jurisdiction, the opening step is the same. Before working with litigation documents, the skill has Claude ask: "Were any of these documents obtained through disclosure or discovery in legal proceedings?" A yes requires confirmation that the use falls within those proceedings, that permission or consent exists, or that the documents are now public. Without that confirmation, Claude is to flag that the disclosed documents may have use restrictions.

Privilege law varies as well. The skill warns that the scope of attorney-client privilege and work product, waiver doctrine and log-form requirements differ materially across federal circuits and state courts. It applies the rules of the forum specified in the config. Its calls may not transfer to a different forum, a transferred case, a multi-jurisdictional production or a choice-of-law question on privilege, and in those situations the review should be re-run against the controlling forum.